A graduate student's notebook crashes whenever Claude's reply arrives without a usable plotting script, because her cell tries to run an empty value.

The Claude Cookbook recipe "Using Haiku as a sub-agent" (March 13, 2024) guards against this in Python by checking before running. Its helper `extract_code_and_response` returns the text between `<code>` and `</code>` plus the prose, or `None` for the code when a tag is missing. The variable `generated_response` holds the text from Claude Opus 5.5.

```python
matplotlib_code, non_code_response = extract_code_and_response(generated_response)
print(non_code_response)
if matplotlib_code:
    exec(matplotlib_code)
else:
    print("No matplotlib code found in the response.")
```

The prose prints either way. The script runs only if one was extracted, and otherwise a message reports that nothing was found. The `exec` call, which runs a string as Python, is there for demonstration only. In production, model-generated code belongs in a sandboxed environment.